A video game studio generates character dialogue with Claude on Amazon Bedrock. The build machine has a region in an environment variable and a different one in its AWS profile, and one script also names a region in code. A developer needs to predict which setting the client will pick.

In the `anthropic` Python SDK 1.x, the Bedrock clients `AnthropicBedrock` and `AsyncAnthropicBedrock` check in a fixed order:

1. The `aws_region=` argument.
2. The `AWS_REGION` / `AWS_DEFAULT_REGION` environment variables.
3. The region configured for the boto3 session or for `aws_profile`.

So the script that passes `aws_region=` uses that value whatever the environment holds. The other scripts use the environment variable, and the profile's region applies only when the first two are absent. If none of the three yields a region, constructing the client raises `ValueError`.